A team lead, Catarina, receives a batch of Claude notes from a contractor and plans to import them unread, reasoning that the app screens notes for hidden commands.

The screening she has in mind wouldn't look at them. In Claude Desktop on third-party (3P), version 20.12914.0 or later, a Claude model on the organization's inference provider checks a memory note for planted instructions, such as ones from a web page, before Claude saves that note in the Claude tab. Memory notes are the short Markdown files that Claude reads at the start of later sessions.

Three kinds of content fall outside the check: notes that users type themselves, imported notes, and the memory of Code sessions. The contractor's files count as imported notes, so Catarina should read them herself before bringing them in.